A new hire at a travel-booking company has joined the Claude Platform organization as a developer, yet she cannot work in the itinerary-assistant project that her team uses. The project is a workspace, and organization users and developers must be explicitly added to each workspace by an admin.

The admin handles it in the Claude Console:

1. Go to the Members page at `platform.claude.com/settings/members`.
2. Click **Add to workspace**.
3. Select the workspace, the organization member and the workspace role. Workspace Developer, for example, lets her create and manage API keys and use the API.
4. Click **Add to workspace** to confirm.

These steps do not apply on Claude Platform on AWS or Claude Models on Google Cloud (Anthropic managed), where the cloud provider's identity and access management controls access and members are not assigned.